**Session files and memory edits during a manual sandbox stop**

A session's files are at risk when you stop its sandbox by hand on self-hosted Claude Managed Agents. If the session has ended, stopping the sandbox can delete the files. On Kubernetes, `/workspace` can go with a pod that shows `Terminating`. Decide whether to copy the session's files before you stop anything, and account for the fact that the sandbox's code runs while you copy. The manual stop also loses any memory edits that the worker hasn't uploaded.